Under heavy concurrency, a Ruby application may find that its Claude API requests have less time left than expected. One cause is an exhausted pool. When every available connection in an `Anthropic::Client`'s HTTP connection pool (default size 99) is checked out, further requests wait for one to free up. The Anthropic Ruby SDK counts this queue time toward the request timeout, so a request with a 5-second limit that waits 3 seconds has already used 3 of them.